**First time letting Claude drive a GUI. I see two computer use tool names floating around. Which goes with Claude Fable 5.2?**

Build on `computer_toolset_20260801`. That is the computer use toolset to pair with `claude-fable-5-2`.

The other name you've seen is probably `computer_20251124`, the earlier tool. Claude Fable 5.2 rejects it with a 400 on every platform except Amazon Bedrock. This rejection is one of the four breaking changes from Claude Fable 5.1, so an example written for an older model may use the earlier tool and then fail when you swap in the new model ID. Bedrock's exception also means that code using `computer_20251124` with Claude Fable 5.2 can run there and still return a 400 once it is pointed at the Claude API.